A freelance developer juggles several AI coding assistants and wants to hear why someone who has tried more than one keeps favoring a particular tool. Jordan Christensen, SVP of Data and AI Engineering at the healthcare software company League, gave his reason in Anthropic's customer Q&A with League. He uses other agentic coding systems and platforms as well, he said, and "I always just keep coming back to the trust." With Claude he knows it will do the thing he needs done, and as he gives it harder problems, it keeps handling them. He called that the whole reason fifty agents can be run at once on one problem. Christensen also said the ceiling keeps moving: every release he has picked up let him hand off something he was still doing by hand a month before.